`Getasession` is the operation ID of the Zoom Cobrowse SDK API endpoint summarized as "Get session details." It is a GET request under the Sessions tag, and its path template carries a `{sessionId}` placeholder for the session being requested. The partner-built Zoom plugin in Anthropic's knowledge-work-plugins repository lists it in its Cobrowse SDK API reference as follows:

```
GET /cobrowsesdk/sessions/{sessionId}
```